A game developer has a script that already reads from Datadog, and now she wants it to send her server's output there as well. She plans to reuse the same base address, such as `https://api.datadoghq.com`, and change only the path. That plan needs one correction.

The datadog-api skill's reference in Anthropic's claude-tag-plugins repository lists `POST /api/v2/logs` as the endpoint for ingesting logs, and notes that it uses a different host. Ingestion goes to `http-intake.logs.${DD_SITE}`, not to the `api.` host, where `${DD_SITE}` stands for her organization's Datadog site. Her script therefore needs two addresses: the `api.` host for calls such as `POST /api/v2/logs/events/search`, and the intake host for sending logs in. The ingest request has a JSON body, so it carries `Content-Type: application/json`.